In the Anthropic Python SDK, `client.messages.create` takes a `service_tier` argument, and the returned message reports the assigned tier in `message.usage.service_tier`. This Claude API call to Claude Opus 4.8 passes `"auto"`, which uses Priority Tier when available and falls back to standard:

```python
client = anthropic.Anthropic()

message = client.messages.create(
    model="claude-opus-4-8",
    max_tokens=1024,
    messages=[{"role": "user", "content": "Hello, Claude!"}],
    service_tier="auto",
)
print(message.usage.service_tier)
```

Service tiers are legacy, and Priority Tier requires an existing capacity commitment.